**Key-value store tools in the Apify plugin**

`get-key-value-store` is the shared stem of four tool names in the Apify plugin for Claude. The complete set of key-value store tools is:

- `get-key-value-store`
- `get-key-value-store-keys`
- `get-key-value-store-list`
- `get-key-value-store-record`

They sit in the plugin's tool list in the Claude marketplace alongside tools for datasets, Actor runs and documentation. Actors are Apify's tools for web scraping, crawling, data extraction and web automation.